# Code review: a Python handler for Claude's `wait` tool

This helper belongs to an agent that uses async tools on the Claude Messages API, which need no beta header of their own. Slow calls get a `tool_result` with `status: "running"`, and the wait tool is declared as `{ "type": "wait_20261101", "name": "wait", "max_wait_seconds": 600 }`. Claude's wait arrives as a `tool_use` block named `wait`, with `stop_reason` `tool_use`. The helper computes how long to hold the call, meaning leave it unanswered.

```python
def hold_seconds(wait_block):
    return wait_block["input"]["timeout_seconds"]
```

**Optional input.** Claude may omit `timeout_seconds`. The API doesn't act on it or enforce `max_wait_seconds`, so this code must take the smaller value, and supply a limit if it wants one when neither is set.

**Missing zero cases.** With nothing running, a result can never come. When the response has another call, including a server tool or MCP connector call without a result, holding delays that call's first result because one message answers them all.

```python
def hold_seconds(wait_block, max_wait_seconds, running, has_other_calls):
    if not running or has_other_calls:
        return 0
    values = (wait_block["input"].get("timeout_seconds"), max_wait_seconds)
    limits = [v for v in values if v is not None]
    return min(limits) if limits else 300  # the application's own limit
```

**Early exits.** The caller should stop holding as soon as a result is ready or the user sends a message. For a user message, answer the wait call and put the user's text last, after any late results. If a call stays running, append a space and Anthropic's recommended instruction, which tells Claude to deal with the user's message and not call `wait` in that response.

**Stuck jobs.** The limit bounds a single wait, and Claude can wait again. Abandoning a job means ending its call.

**Caching.** A hold longer than the prompt cache's lifetime loses the cache.